Tomás, a freelance video maker, wants Claude to build and change animations in his design files. Before he begins, he wants to know what he must have, what he will be asked to approve, and which files Claude will touch.

Connecting the Jitter connector, which links Claude to the Jitter motion design platform, requires a Jitter account. The steps are these:

1. Add the connector to Claude from its listing in the Claude marketplace.
2. Sign in to Jitter with OAuth, the sign-in method the connector uses.
3. Approve access to his files, including write access.

Write access is part of the approval because Claude needs it to create and edit designs. As for reach, the listing states that Claude acts only on files in the user's account, which for Tomás means his own Jitter account.